**The economics of Claude Fable 5 orchestration at Block**

Claude Fable 5 orchestration, in which Fable plans a code migration and directs smaller worker models, had economics that "work out well," according to Bradley Axen, Block's Head of AI Capabilities. Speaking in October 2026, he said early results showed the orchestrator using frontier tokens for complex, upfront planning and then driving a higher percentage of tokens to the smaller workers, without a drop in quality. He added that in any given migration Block might merge a thousand pull requests orchestrated by Fable.